An on-demand compaction call stands apart from the turns of a conversation. In this Claude API beta (header `compact-2026-09-04`), a request with `"compaction": {"type": "summarize"}` gets back a `content` array with exactly one item, a `compaction` block that holds the summary and its signature. Claude includes neither a reply nor thinking in the response. If the final message in the request is a question from the user, that question is summarized along with everything else and is not answered.